# Questions about inspecting an `anthropic_beta_bedrock_memory`

The `anthropic_beta_bedrock_memory` resource of the Anthropic Terraform provider is a text document at a path inside a memory store. Its read-only attributes answer most questions about the memory's state.

**Why is `content` null?**
A response that uses `view=basic` returns `content` as `null`. That value does not indicate an empty memory, which is created by passing `""` as the content.

**Can a change be detected without fetching the text?**
Yes. Two attributes are set regardless of `view`: `content_size_bytes`, the size of the content in UTF-8 bytes, and `content_sha256`, the content's hash.

**How large can the text be?**
The `content` argument accepts UTF-8 text up to 100 kB (102,400 bytes).

**When was the memory created or last changed?**
`created_at` records the creation time and `updated_at` records the most recent change. Both are in RFC 3339 format.

**Which memory version is the current one?**
No flag on a memory version marks it as the latest. The memory's `memory_version_id` attribute holds the ID, in the form `memver_...`, of the version containing the current content. Compare each version's ID with that field to find the match.

**Who made the last change?**
`updated_at` gives only the time. For the author, go to the memory version that `memory_version_id` references and read its `created_by` field.